**Questions from a non-lawyer about the ip-legal cease-desist skill**

These answers concern the cease-desist skill of the ip-legal plugin in Anthropic's claude-for-legal GitHub repository.

**What extra step applies to someone who is not a lawyer?**
The notice shown before delivery of the draft adds a warning that sending a cease-and-desist letter is an affirmative assertion of rights that can be held against the sender. It asks whether the user has reviewed the letter with an attorney. If not, it offers a one-page summary to bring along: parties, rights asserted, infringing conduct, demand, posture, risks flagged, what could go wrong, and specific questions.

**Where does the skill suggest finding counsel?**
It calls the professional regulator's referral service the fastest starting point. That is the state bar in the US, the SRA/Bar Standards Board in England & Wales, or the Law Society in Scotland, NI, Ireland, Canada and Australia. The ABA IP section, state IP associations and, in the UK, CIPA/ITMA maintain referral rosters.

**How threatening will the letter sound?**
The enforcement posture decides. Under a conservative posture the wording is "we'd like to discuss before considering further steps," and under a measured one it is "we reserve all rights." An aggressive letter threatens an injunction, statutory damages under 15 U.S.C. §1117 / 17 U.S.C. §504, and attorneys' fees.

**What does the letter ask of the recipient?**
After stating the who, what, where, when and evidence of the conduct, it makes a numbered, specific and proportionate demand. The deadline is a calendar date with a method of confirmation. The recipient is also told to preserve related documents, communications and metadata. Rights are reserved "without waiver of any claims or remedies, whether at law or in equity".

**Who signs?**
The signature block names the approver set in the practice profile, the plugin's configuration file.